**What machine does Claude's code actually run on? I want to size my workload.**

With the Claude API's code execution tool, Claude's commands run in a secure, Linux-based container built for code execution, with an emphasis on Python. The specifications are:

- Python 3.11
- x86_64 (AMD64) architecture
- 5 GiB of RAM
- 5 GiB of workspace storage
- 1 CPU

For sizing, whatever a script loads into memory has to fit within the 5 GiB of RAM, and the files in the workspace have to fit within the 5 GiB of disk. Plan for a single CPU, and keep any Python code you ask Claude to run compatible with version 3.11.